A telecom provider has standardized on Claude Sonnet 5. Its subscriber chat handles heavy traffic, its engineers want help with everyday code, a small group fights a stubborn concurrency bug, and one architect is validating a network redesign at any price.

Each group can get a different trade-off from `output_config.effort`, the Claude Messages API field that sets how many tokens the model spends. On Claude Sonnet 5, `low` is the choice for the subscriber chat, since it targets high-volume or latency-sensitive chat and non-coding use. Everyday engineering stays on `high`, the default on the Claude API and Claude Code. That level suits complex reasoning, coding and agentic tasks where quality matters more than speed or cost.

The concurrency bug calls for `xhigh`, intended for the hardest coding and agentic tasks. The architect sends `output_config={"effort": "max"}` from the Python SDK, which gives the highest capability with no limits on token spending.